While chasing a failure in her gym's class-booking integration, Mei added a line that prints every incoming request in full. The output now contains the booking system's API key along with members' names and email addresses, and she is about to paste it into a team chat to ask for a second opinion.

Her integration is a Model Context Protocol (MCP) server, and debugging one carries two security considerations. The first is sensitive data: sanitize logs, protect credentials, and mask personal information. For Mei, that means removing the API key and masking the names and addresses before the excerpt goes anywhere, and changing the logging line so that it stops recording them.

The second is access control: verify permissions, check authentication, and monitor access patterns. As she debugs, Mei confirms what the server is permitted to do, checks that authentication works as intended, and watches how the server is being accessed.